**One check before moving to a new thread**

A music-mastering assistant stores sessions as message threads on the Claude API and processes audio through async tools, whose calls can return several `tool_result` blocks. Its code starts a new thread whenever threshold compaction (beta) returns a summary, sometimes while a track is still processing.

Before that create request, the app searches its own copy of every message sent on the thread, including the request that reached the trigger. It looks for a call whose latest `tool_result` has `status: "running"`.

If there is one, the app doesn't create the thread. It sends the full conversation without `thread` but still with the `compact_20260112` edit, keeping the earlier messages and passing the `compaction` block back after them. It carries on without `thread` until a later `compaction` block has a summary and no call is running at it, then starts the new thread from that block.